**Permanently turning off a Claude API key**

Whether a key can be restored depends on how it was turned off. Disabling an API key in the Claude API is reversible, because enabling the key switches it on again. For a permanent shutdown there is a separate beta call, and once it is made there is no reversing it:

```
POST /v1/organizations/api_keys/{api_key_id}/revoke
```

That irreversible operation, which takes the key's ID as `{api_key_id}`, is called Revoke API Key.